In async Python, reading a Claude API response body on demand takes different syntax depending on the method. Calls that deliver one result (`.parse()`, `.json()`, `.text()`, `.read()`) need `await`, while the piecewise `iter_` methods (`.iter_lines()`, `.iter_text()`, `.iter_bytes()`) are consumed with `async for`. All of it happens inside an `async with` block around `.with_streaming_response` on the Anthropic Python SDK's async client.

```python
import asyncio
from anthropic import AsyncAnthropic

client = AsyncAnthropic()


async def main() -> None:
    async with client.messages.with_streaming_response.create(
        model="claude-opus-5-6",
        max_tokens=1024,
        messages=[{"role": "user", "content": "Hello"}],
    ) as response:
        message = await response.parse()
        print(message.content)


asyncio.run(main())
```